**Design note: running a Claude Code session as a subagent**

A subagent definition in Claude Code can also shape the main conversation. Starting with `--agent <name>` gives the main thread that subagent's tool restrictions and model:

```bash
claude --agent code-reviewer
```

The startup header shows `@code-reviewer` to confirm that the agent is active. Built-in subagents such as `Explore` are valid values too.

**What is replaced.** A custom subagent's system prompt takes the place of the default Claude Code system prompt entirely, in the same way `--system-prompt` does. The exception is an agent whose prompt is empty.

**What still loads.** `CLAUDE.md` files and project memory arrive through the normal message flow. Setting `omitClaudeMd` in the agent's definition does not stop them in this mode.

**What is missing under `-p`.** A session run with `-p` as a custom agent that has its own prompt starts without the git status snapshot.

**Naming a plugin's agent.** The bare name is enough for Claude Code to find it. The scoped name, with the plugin name in front, resolves the ambiguity when several plugins provide agents with the same name, and it includes the subfolder if the agent sits in one under the plugin's `agents/` directory:

```bash
claude --agent security-reviewer
claude --agent my-plugin:security-reviewer
claude --agent my-plugin:review:security
```

**Making it the project default.** Put the name in `.claude/settings.json`:

```json
{
  "agent": "code-reviewer"
}
```

If a session has both this setting and the `--agent` flag, the flag wins.